The lua-lsp plugin is a Lua language server plugin for Claude Code. It lives in the `plugins/lua-lsp` folder of Anthropic's GitHub repository anthropics/claude-plugins-official, where the `/plugins` directory holds internal plugins developed and maintained by Anthropic. Its README describes what it offers in a single line: a "Lua language server for Claude Code, providing code intelligence and diagnostics."